Someone with artifacts on a Claude profile (a beta feature on Ultra plans) who is joining an organization can preserve everything by keeping both accounts. The other choice costs the artifacts: they leave the profile, their public links go dead, and they can't be restored to it, although the username and the profile itself survive. That outcome follows from deciding to use only the Team or Enterprise organization after joining it.